**Both forms of the `--self-test` command**

`--self-test` makes the Python script `drop_block_probe.py` confirm that the Claude API enforces preserved thinking (the match between a `thinking` block and its earlier conversation) for a given model. The two invocations differ only in their ending:

```text
python3 shared/preserved-thinking-migration/drop_block_probe.py --self-test --model <the target model id> --yes
python3 shared/preserved-thinking-migration/drop_block_probe.py --self-test --model <the target model id> --yes --mode error
```

The first line expects the edited replay to return a `thinking_dropped` entry. The second expects that replay to be refused with a 400.